**Q: I put `blockReadsExemptPaths` in `~/.claude/settings.json` and Claude Code ignores it. What am I missing?**

The location is the problem. `permissions.blockReadsExemptPaths`, which exempts paths from the `blockReadsOutsideWorkingDirectories` block, has Host only scope: it applies only when passed through the `--settings` flag, the Agent SDK's `settings` option, or the SDK's `applyFlagSettings()` method.

Check these details too:

- The value is an array of absolute paths to local files or folders, and it is unset by default.
- A symlink needs two entries, one for the link and one for its target.
- The key does nothing with the `--restricted` flag, or in a background session on v2.1.323 or later.
- It requires Claude Code v2.1.315 or later.